To find out what a non-triggering Claude skill's description lacks, an author can get Claude to repeat it and then revise the text based on the gaps. Anthropic's guide to building skills says Claude will quote the description back when asked, which makes omissions visible. The prompt it proposes, with the real name substituted for the bracketed placeholder, is: "When would you use the [skill name] skill?"